An auditor has inherited a ten-tab financial model from a departed colleague and needs every tab checked for mistakes and gaps. She wonders how an AI tool would get through a workbook that large.

Shortcut, the spreadsheet tool from Fundamental Research Labs, uses Claude in a multi-agent architecture that can run 10+ Claude sub-agents simultaneously, according to Anthropic's case study on Shortcut's use of Opus 4.6. When a user asks Shortcut to audit a complex workbook, the system spins off multiple sub-agents that explore each sheet in parallel, similar to how Claude Code operates. For a ten-sheet financial model like the auditor's, that might mean six to ten agents, each analyzing a different tab for errors, structural issues, and missing data. The sub-agents gather context and feed their findings back to a main agent.